The Zoho Mail MCP Server, also called the Zoho Mail MCP connector, is a listing named Zoho Mail in the Claude marketplace on claude.com. It lets AI assistants access and manage emails using natural language, and it covers mailbox data as well as the messages themselves. The listing page carries an "Add to Claude" option, which opens in a new tab.